**`clear_tool_uses_20250919`: who gets a warning**

`clear_tool_uses_20250919` is a context editing strategy that clears old tool results from a conversation. Whether the model hears about the clearing in advance depends on the model. Claude 5.5 and earlier models get a warning first. Claude Sonnet 5.6 gets none, and once the results have been cleared it might fetch them again. An application that migrates with this strategy enabled can see the difference even though its requests succeed.